An organization that already holds an Anthropic commitment can put it toward a creative AI platform powered by Claude. The purchase goes through the Claude Marketplace, where the product's page shows a "Request to buy" option. Applying a commitment depends on the organization having an existing one. The product offered on these terms is Runway.